A brand that operates more than one store may need a data connection to Claude that handles all of them. Support for such multi-store setups, along with compatibility with major e-commerce integrations, is stated in the Claude marketplace listing for Polar Analytics, the plugin from Polar that brings a commerce brand's data into one place.